# A planning conversation: two teams, one Google Cloud project

Priya runs platform engineering. Tom's team wants self-hosted sandboxes for Claude Managed Agents (beta), in which tools execute on the company's own machines through a worker process. The company uses Claude Models on Google Cloud (Anthropic managed).

**Tom:** Our services are in Java. Can we use the SDK's worker helper?

**Priya:** The Java SDK has none. `EnvironmentWorker` and the poller exist in Python, TypeScript and Go, and they are missing from Java, Ruby, PHP, C# and Rust. Elsewhere you would choose one of those three languages or the `ant` CLI. On our platform neither route is supported, so you write the worker and call the Environments Work endpoints yourself.

**Tom:** Then I'll generate an environment key in the Console.

**Priya:** Those keys don't work here. Your worker signs in with Google Cloud credentials, and it needs `roles/claude.user` on the project.

**Tom:** Would `roles/claude.admin` do?

**Priya:** It would function, but it brings organization-level access along with it. `roles/claude.user` is sufficient for the worker.

**Tom:** The analytics team shares our project but has its own workspace. Does the role keep my worker out of theirs?

**Priya:** No. The role reaches every workspace in the project, so separate workspaces don't separate access. If your two teams need to be kept apart, each gets its own project.

**Tom:** Is a new project the whole change?

**Priya:** A separate project also means a separate Anthropic organization, so plan for both.